Developers who want a full JSON sample of a common FHIR R4 resource can find eight of them in one file. They cover Patient, a vital-signs Observation, Encounter, Condition, MedicationRequest, Medication, OperationOutcome and CapabilityStatement. That file is `references/resource-examples.md`, which ships with the `fhir-developer` skill in Claude for Healthcare, Anthropic's plugin in the anthropics/healthcare GitHub repository. Anthropic labels the whole plugin experimental: it has not been validated for clinical use, and it is offered as-is so that it can be evaluated against test/sandbox systems.